**What does putting `"*"` in `allowedEgressHosts` do to the Chat sandbox?**

It switches network filtering off there. In Chat in Claude Desktop on third-party (3P), `allowedEgressHosts` lists the hosts that commands can reach from the advanced file analysis sandbox, the local VM where Claude runs code against attached files. With `"*"` in the list, those commands can reach any host. Sandbox network access requires Claude Desktop 2.42304.0 or later.

By default, sandbox commands run without an approval prompt, can upload anything the sandbox can read, and can run what they download. Web fetch in Chat shares this list. To have Claude ask before each command, set `"Bash"` to `"ask"` in `builtinToolPolicy`; tasks and Code sessions follow that policy as well.